At most 8,192 characters of instructions can be set for Claude in a Claude Tag Slack channel through the Anthropic Terraform provider. White space at the start and end of the text is trimmed before the length is measured. Blank text has the same effect as null: the stored instructions are cleared. The text goes in the string `instructions`, inside `settings` on the `anthropic_beta_claude_tag_slack_channel` resource.

```terraform
resource "anthropic_beta_claude_tag_slack_channel" "example_beta_claude_tag_slack_channel" {
  slack = {
    channel_id   = "C0456EFGH"
    workspace_id = "T0123ABCD"
  }
  settings = {
    enabled      = true
    instructions = "Keep replies short."
  }
}
```